Priya runs operations for a small logistics firm. Some of her jobs have five or six stages, and she has been handling them by asking an AI one question, copying the answer, then typing the next request. By the fourth step she feels like a messenger carrying notes between stages.

Claude Cowork fits her problem because it lets a user delegate complete, multi-step work to Claude. The thing she hands over is the whole job, with all of its stages, and not one isolated question at a time.

Once she delegates a job in Claude Cowork, Priya has two ways to proceed. She can work alongside Claude when she wants to provide input, or she can let the task run on a schedule while she deals with other priorities.